**The `anthropic` requirement line, style by style**

`anthropic` is required at version 1.x of the Python SDK in whichever style the dependency file already follows:

```
anthropic>=1,<2              # range
anthropic~=1.0               # compatible release
anthropic==<latest 1.x>      # exact pin
```

Poetry expresses the compatible-release form as `^1.0`. For an exact pin, substitute the newest published 1.x version number. The extras `anthropic[bedrock]`, `[vertex]` and `[aiohttp]` carry over from 0.x with no change.